"Identity management (SSO, JIT, SCIM)" is a collection in the Claude Help Center that holds 15 articles. It covers three tasks for a team: configuring single sign-on (SSO), configuring provisioning, and configuring directory sync. JIT and SCIM, the other two abbreviations in the title, are the two ways of provisioning that the collection addresses. Five articles are listed directly in the collection, alongside two sub-collections organized by identity provider.